**My team writes C# and PHP, not Python. What are the ticket classifier's function and argument called in Anthropic's examples for other languages?**

The Claude ticket routing guide adapts the names by language. The function that sends a support ticket to Claude and returns its summary and intent is `ClassifySupportRequest()` in C# and `classifySupportRequest()` in PHP. TypeScript, Go and Java also use `classifySupportRequest()`, while Python uses `classify_support_request()`.

For the string argument that holds the ticket text, C# uses `ticketContents`, the same as TypeScript, Go and Java. PHP writes it as `$ticketContents`, and Python as `ticket_contents`. Note that C# is the only one of the six with a capital first letter in the function name.